**Questions and answers: writing the body of a slash command**

These answers draw on the command-development skill in Anthropic's plugin-dev plugin, which includes sample Claude Code slash commands and tips for authors.

*Who is a command's body addressed to?*
It is addressed to Claude. The skill's samples are written as instructions for Claude and not as messages to users.

*How does a sample limit the scope of a code change?*
The `/quick-fix` command asks Claude to identify the issue, find relevant code, propose a fix and explain the solution. It calls for a simple, direct solution that makes minimal changes, follows existing patterns and introduces no breaking changes. Code changes must come with file paths and line numbers.

*How does a sample shape a longer answer?*
The `/explain` command, stored at `.claude/commands/explain.md`, begins this way, where `@$1` is the first positional argument written with the @ file syntax:

```markdown
---
description: Explain how code works
argument-hint: [file-or-function]
---

Explain @$1 in detail
```

Five parts follow: overview, step-by-step walkthrough, inputs and outputs, edge cases and usage examples. The last line reads "Explain at level appropriate for junior engineer." Sample calls are `/explain src/utils/cache.ts` and `/explain AuthService.login`.

*What advice does the skill give authors of simple commands?*
It offers seven tips. Keep to a single responsibility with a clear purpose, start without frontmatter and add complexity gradually, and verify each feature incrementally. Pick a name that indicates the command's purpose, always document arguments with `argument-hint`, show usage examples in comments, and consider missing arguments or files.